# Design note: identifier and product columns for stored Claude analytics

This note covers a table layout for data pulled from the Claude API's organization analytics endpoints, starting with Get Plugin Usage (`GET /v1/organizations/analytics/plugins`).

**Plugin identity.** We do not store `plugin_id` as a primary key. Today it duplicates `qualified_plugin_name`, the plugin and marketplace name (for example `serena@claude-plugins-official`), and is not an ID. In a future API version it will instead return the plugin's ID, the value now delivered in `organization_plugin_id`. Storing it raw would mix names and IDs in one column across that change. The table keeps separate nullable columns for `qualified_plugin_name` and `organization_plugin_id`, plus `plugin_name`.

**Product column.** A shared enumeration holds the five canonical Cost & Usage product names: `chat`, `claude_code`, `cowork`, `office_agent` and `chat_cowork_unified`. The final value denotes Chat and Cowork unified, which is Cowork's features inside claude.ai chat. The per-surface detail of an `office_agent` row arrives in its `office_metrics`, so it needs its own storage and not extra enumeration values.

**Per-endpoint rules.** The loader cannot send one grouping to every endpoint. Plugin rows carry `product` only when grouped by it, and only as `cowork`, `claude_code` or `chat_cowork_unified`. Rows from `/artifacts` can also be `chat`, giving four values, because those are the surfaces that create artifacts; `office_agent` does not occur there. For `/apps/chat/projects` the loader omits `product` from both `group_by[]` and `filter[]`, because that endpoint does not support the dimension and rejects such entries. Its table has no product column.